Asked to find out why a library's book-recommendation kiosk costs so much, a developer measures the system prompt, finds it modest and stops. The prompt is one item among eleven in a code-based cost estimate for a Claude API application:

1. Prefix: system prompt and tool schema size, plus any dynamic values in them.
2. Reference material inlined into every request.
3. Tools: schema tokens, and whether every request needs each tool.
4. Loop: depth in turns and accumulating tool results.
5. Dynamic workflows, on Managed Agents.
6. Media entering at full size.
7. Output: response length and `max_tokens`.
8. Model and `effort`.
9. Caching: `cache_control` breakpoints and the cache token counts.
10. Latency tolerance: whether some work can batch.
11. Price modifiers such as `speed` or `inference_geo`, and billed refusals.

Working through all eleven shows which levers apply to the kiosk, and those get sized and ranked before any code changes.